**Comparison: three ways to add a domain to a commerce agent**

Anthropic's commerce agents guide of September 2, 2026 describes three mechanisms, with skills as the main one and the other two as exceptions.

| Mechanism | How it works | When it fits |
|---|---|---|
| Agent skill | Instructions load into the main agent, which already holds the entire history | Per-domain modularity and context control without the handoff tax |
| Subagent called as a tool | The work happens in the subagent's own context window, and a compact answer returns to the orchestrator | A narrow or self-contained task that benefits from a dedicated context window |
| Hand-off | Another agent takes over the task and works with the user through its own loop until done | A domain that already has a purpose-built agent |

Anthropic reported that across several enterprise deployments, a single agent with skills consistently beat both the one-prompt-for-everything design and the subagent design on quality, often at lower cost and latency per task.

The guide's production example of the second row is a deep-research subagent. It searches and reads documents, writes and runs code, traverses data models and hits dead ends, and the orchestrator receives only the compact result.

For the third row, the guide names pharmacy and financial services, where a dedicated agent with its own compliance surface may already exist and a hand-off can be the right move. Ownership of the conversation separates this from delegation. After a hand-off the domain agent is the user's counterpart. Under delegation the orchestrator stays in that role and bounces the domain agent in and out within a single turn, degrading on every exchange.

The guide adds that smarter models handle longer context, more skills and more tools, so the limits behind today's placement rules loosen with each model generation.